Before approving a new tool for his Java team, an engineering manager named Oumar wants to read about the server behind Claude Code's Java support. He asks where its code lives and whether any other editor tooling is built on it.

The README of the jdtls-lsp plugin, in Anthropic's claude-plugins-official repository, answers both questions. The plugin provides Eclipse JDT.LS, a Java language server that gives Claude Code code intelligence and refactoring. According to that README, Eclipse JDT.LS is hosted on GitHub at eclipse-jdtls/eclipse.jdt.ls, which Oumar can open at https://github.com/eclipse-jdtls/eclipse.jdt.ls.

The README also points to the VSCode Java Extension, found at https://github.com/redhat-developer/vscode-java, and notes that it uses JDT.LS. By that account, any of Oumar's developers who use redhat-developer/vscode-java already work with the same language server that jdtls-lsp provides for Claude Code.